**Testing on a staging host without per-action questions**

A host like `staging.example.com` can look public while leading only to private addresses. In Claude Desktop on third-party (3P) 20.12914.0 or later, a user in a Code session on the device can let Claude read, click, and type on such a site in the built-in browser without asking in Code sessions; **Auto mode** adds running scripts. The option is **Always allow** on the question, and it takes a confirmation in a second window.

Setting `autoModeEnabled` or `mcpPersistentAlwaysAllowEnabled` to `false` hides the option and voids past choices. It may also be unavailable under Enterprise Admin Console management.